A chess-coaching site starts games on Claude Haiku 5.5 and moves subscribers to Claude Opus 5.5 for deep analysis in the same conversation. After the developer fixed the history edits, the eval script still prints "failed" because it rejects any response with something in `input_transformations`.

The script may be merging two checks. On models with preserved thinking, both of these included, the prefix check verifies that the system prompt, tools and messages before a `thinking` block are unchanged. A separate model check decides whether the current model can read the block at all.

In Arm 3 of the three-arm protocol, the fixed harness run with `drop_block` set, model-check entries are counted separately from `prefix_binding_mismatch` entries. The zero target applies to `prefix_binding_mismatch`. The developer splits the tally into two columns, requires zero in the mismatch column, and keeps the model-check count as its own number.